A Ruby application can spot a failed tool call and either abort or just record it before the error travels to Claude. With the beta tool runner in Anthropic's Ruby SDK, failures appear in the newest history entry, provided it is a `:user` message with Array content, as blocks matching `block[:type] == :tool_result && block[:is_error]`. The version below logs through the application's `logger` and lets Claude respond; a `raise` in that spot would halt execution. The loop ends on a nil message or a non-`:tool_use` stop reason, and each pass is driven by `runner.next_message`.

```ruby
loop do
  message = runner.next_message
  break unless message

  last = runner.params[:messages].last
  if last && last[:role] == :user && last[:content].is_a?(Array)
    last[:content].each do |block|
      if block[:type] == :tool_result && block[:is_error]
        logger.error("Tool error: #{block[:content]}")
      end
    end
  end

  break if message.stop_reason != :tool_use
end
```